Which of the changes in a faster Claude API setup did how much of the work? If a chosen setup keeps three latency changes, its overall gain does not reveal how that gain divides among them. Switching each of the three off once, and measuring the setup without it on the eval, shows each one's share. The measured search does this as its sixth stage, after the two results have been chosen and before the fresh pass that produces the reported numbers.